Before citing figures from a new data tool in a story about local development, a reporter in Maryland wants to know who made it. Readers will ask whether the numbers come from a private vendor, an advocacy group, or the government. For Maryland Community Compass, the answer is a partnership. The Maryland State Innovation Team built the platform in partnership with Anthropic, the company behind Claude. It is the State of Maryland's own neighborhood development platform, offered free. The reporter can therefore credit it accurately as a state platform, built by the Maryland State Innovation Team together with Anthropic, and can add that it is listed in the Claude marketplace, where it can be added to Claude.